Sorting a Claude application's requests by how long they took gives three useful places to look. The request in the middle, with half quicker and half slower, is p50, the median. Concern about the slowest 1 request in 10 points to p90. For the rarest delays, the slowest 1 in 100, the figure is p99. A developer picks among these three when the `/claude-api latency-optimize` workflow asks "Which requests?".